Ines, a graduate student pulling satellite imagery from AWS, uses the standard credential variable names. She wants Claude Code's sandboxed scripts to see placeholders while their requests still succeed, and she has started drafting extra configuration to declare that the three variables belong together.

She can delete the draft. Claude Code links `AWS_ACCESS_KEY_ID`, `AWS_SECRET_ACCESS_KEY`, and `AWS_SESSION_TOKEN` into one AWS credential automatically when their whole values are masked in `sandbox.credentials.envVars`:

```json
{
  "sandbox": {
    "credentials": {
      "envVars": [
        { "name": "AWS_ACCESS_KEY_ID", "mode": "mask" },
        { "name": "AWS_SECRET_ACCESS_KEY", "mode": "mask" },
        { "name": "AWS_SESSION_TOKEN", "mode": "mask" }
      ]
    },
    "network": { "tlsTerminate": {} }
  }
}
```

The setting `sandbox.credentials.awsPairs`, which groups variables so the sandbox proxy can re-sign SigV4 requests, is unset by default and needed only for other names. If Ines names any conventional variable in a pair later, that replaces the automatic pairing.